**A Claude Code notice about organization configuration that doesn't interrupt work**

Users on Team and Enterprise plans, where organization Owners can configure Claude Code centrally through server-managed settings, may come across an informational line about their organization's configuration. The right response is to carry on with the task, because the line is only a notice. Its exact wording is `Your organization may apply global configuration to Claude Code`.